# How to chart daily token usage with the Usage and Cost Analytics API

These steps produce chart-ready rows from the usage endpoint of Claude Platform's Usage and Cost Analytics API. The API is in beta, so direct HTTP requests need the `anthropic-beta: analytics-usage-cost-2026-08-24` header and an `anthropic-version` header.

**1. Choose a bucket size.** The optional `time_bucket_width` parameter accepts `1m`, `1h`, or `1d`. It divides each combination of grouped dimensions into UTC buckets.

**2. Sort by time.** Bucketing alone doesn't make the results chronological. The `order_by` metric ranks rows across the whole range, biggest first, so a busy Thursday can precede a quiet Monday. A time series needs `order_by=time` together with `time_bucket_width`.

**3. Pick a direction.** With `order_by=time`, the newest bucket comes first. Add `order=asc` for a chart that reads from oldest to newest. Inside each bucket, the largest rows lead.

```text
GET /v1/organizations/analytics/usage?starting_at=2026-09-01T00:00:00Z&ending_at=2026-09-08T00:00:00Z&time_bucket_width=1d&group_by[]=model&order_by=time&order=asc
```

**4. Map the row to the chart.** Each row's three parts supply what you need. Use `starting_at` and `ending_at`, which now hold the bucket's bounds, for the horizontal axis. Use `group.model` as the series name and `usage.total_tokens` as the value. On the cost endpoint the metrics object is named `cost`.

**5. Handle gaps.** The API emits no row for a bucket without usage or cost, so your code adds any zero points the chart requires. Treat the latest buckets with more care, because a missing recent bucket can also mean that its data hasn't arrived yet.